# Decision Guide: Answering Questions About Plugins in Claude Enterprise

Administrators of a Claude Enterprise organization have two sets of APIs for questions about plugins: the Plugins API, which inventories and manages them, and the Analytics APIs, which report usage. The wording of the question points to the right call.

**"Which plugins exist here?"** Call `GET /v1/organizations/plugins` in the Plugins API. Expect that the list might be longer than your own release records, because members and administrators can also add plugins directly in claude.ai. Plugins published by Anthropic are left out of this inventory.

**"Who can use a plugin that the organization owns?"** Read its installation settings, which control access to organization-owned plugins, with `GET /v1/organizations/plugins/{plugin_id}/installation_settings`.

**"How do I change that access?"** Send `POST /v1/organizations/plugins/{plugin_id}/installation_settings/{target}` to set it, either for the whole organization or for one group. `DELETE` on the same path removes either kind of setting.

**"Who received a plugin that a member shared?"** Use `GET /v1/organizations/plugins/{plugin_id}/shares`. A share records who a member has shared their own plugin with. The resource is read-only, so this endpoint suits reporting and offers no way to add or remove a share.

**"Which plugins and skills do members actually use, and how often?"** Turn to the Analytics APIs, since usage reporting lies outside the Plugins API.

**"How much is an Anthropic-published plugin used?"** The Analytics APIs answer this too. They report the usage of Anthropic's plugins even though the Plugins API does not inventory them.

Ownership separates the two access questions: installation settings apply to plugins that the organization owns, and shares describe a member's own plugins.